Turning off an IP allowlist (beta) is still possible after everyone who could edit it has been shut out of its settings page. In a Claude Platform organization those people are admins and owners, and in Claude Enterprise they are owners and primary owners. Try the other fixes first: a listed network, a colleague with the right role, or the settings page itself. If none of those people can open the page, ask Anthropic support at support.claude.com to disable the allowlist.